**Drawing only your own transcript row**

Two Claude Code mods can both name a terminal transcript row `build-status`, so matching on the row's `id` alone could make one mod draw the other's line. The safe check tests the owning plugin as well as the id. It belongs at the top of the `ui.render` hook for the `Placed` render site, which Claude Code runs for each mod's rows. Rows come from `$.ui.place`, in v2.1.314 or later. The body of such a hook in JavaScript:

```javascript
if (e.props.plugin !== $.plugin.name || e.props.id !== 'build-status') return next(e)
const { Text } = $.ui.resolve(e)
return Text({ children: ['Build: passing'] })
```